Oskar maintains a collection of twenty plugins written by different teams. Before it syncs into claude.ai, he wants a list of the ones that would be left behind, so that he can message each author with a reason.

He uploads the marketplace as a `.zip` to Validate Plugin Marketplace Archive (`POST /v1/organizations/plugin_marketplaces/validate_archive` in the Claude API) and reads `plugin_errors` in the report. It has one entry per plugin that a synchronization would skip entirely:

```json
{
  "error": "error",
  "error_code": "marketplace_sync_plugin_missing_manifest",
  "name": "name"
}
```

`name` is the plugin's name as `marketplace.json` declares it, `error` explains why it would be skipped, and `error_code` is the stable value to branch on. Some codes, such as `marketplace_host_timeout`, mean trying again later, and more codes may be added. The endpoint serves Claude Enterprise organizations only, not Claude Platform (Claude Console) organizations or those with HIPAA readiness enabled.